**Q: I worry that some of my "supports" are really just doing the assignment for kids. Does Anthropic's differentiation skill have a way to tell the difference?**

It has a single test. The ELA reference of the `k12-lesson-differentiation` skill asks: "does the scaffold leave the intellectual work to the student, or does it perform the work for the student?" If a support performs the work, the reference says it is not a scaffold. A pre-filled graphic organizer that leaves only a blank for the final answer is one of the failure modes it lists. A frame such as "My claim is ______. One reason is ______." is acceptable because it structures thinking without completing it.